# Worked example: taking an API key out of service with the Claude API

An administrator wants to retire one of an organization's API keys in stages, using the Claude API's beta organization API. In the requests below, `{api_key_id}` stands for the ID of that key.

The administrator begins by looking the key up with Retrieve API Key:

```
GET /v1/organizations/api_keys/{api_key_id}
```

This Admin API endpoint requires an Admin API key and is meant for managing keys programmatically. It answers with information about the single key that has this ID, and it never returns the secret value. The method matters here, because the identical path sent with POST is a different endpoint, Update API Key:

```
POST /v1/organizations/api_keys/{api_key_id}
```

Next, the administrator switches the key off in a way that can be reversed, with Disable API Key:

```
POST /v1/organizations/api_keys/{api_key_id}/disable
```

The key now remains off until someone enables it again. Suppose a colleague reports that a project still needs it. Enable API Key turns the disabled key back on:

```
POST /v1/organizations/api_keys/{api_key_id}/enable
```

Later the project ends and nobody needs the key. The administrator then calls Revoke API Key:

```
POST /v1/organizations/api_keys/{api_key_id}/revoke
```

Revoking is permanent. It turns the key off for good and can't be undone, which is why the administrator left it until last.